**Q: Claude Opus 5.5, Messages API. Which accounts get an error for editing earlier turns before a thinking block?**

Only API accounts created on or after August 31, 2026 (00:00 UTC). The check is called preserved thinking: it rejects a request when the system prompt, tools, or messages preceding a thinking block (Claude's encrypted reasoning) have been changed. Accounts created before that moment aren't subject to it on Claude Opus 5.5.

The same cutoff holds for Claude Fable 5.1, Claude Sonnet 5.5, and Claude Haiku 5.5. It doesn't carry over to Claude Fable 5.2 or Claude Mythos 5.2, where preserved thinking applies to old and new accounts alike.